**How to generate text embeddings with VoyageAI in Python for a Claude API project**

A text embedding is a list of numbers that represents the meaning of some text. Anthropic doesn't currently provide embedding generation, so the Claude Academy course "Building with the Claude API" recommends VoyageAI as the provider. These steps take a Python notebook from no setup to a working embedding function.

1. Sign up for a VoyageAI account. It is separate from your Anthropic account.
2. Get a VoyageAI API key, which is free to get started.
3. Add the key to your environment variables by placing this line in the project's `.env` file, next to `ANTHROPIC_API_KEY`:

```bash
VOYAGE_API_KEY="your_key_here"
```

4. Install the VoyageAI library from a notebook cell:

```bash
%pip install voyageai
```

5. Load the `.env` file, create the client and define a helper function:

```python
from dotenv import load_dotenv
import voyageai

load_dotenv()
client = voyageai.Client()

def generate_embedding(text, model="voyage-3-large", input_type="query"):
    result = client.embed([text], model=model, input_type=input_type)
    return result.embeddings[0]
```

The helper wraps its `text` argument in a list before passing it to `client.embed`, and it returns the item at index 0 of `result.embeddings`. Unless the caller overrides them, the model is `voyage-3-large` and `input_type` is `"query"`. Running `generate_embedding` on a text chunk gives back a list of floating-point numbers, which is the embedding of that chunk.